**Q: The Apple package is itself in beta, so surely it lets me switch on Anthropic's beta features with a beta header?**

Those are two different things. Claude for Foundation Models, the Swift package for Apple's Foundation Models framework, is in beta because it targets the server-side language model API introduced in the OS 27 betas, and its APIs might change. That status does not give it beta header support. Beta headers cannot be sent through the package: Apple's Foundation Models provider protocol has no representation for them, and the package exposes only what that protocol can express. The `headers` argument on `.proxied` serves another purpose, letting your own proxy authorize the caller.